`qbo_accounting_get_sales_by_product_summary` is a QuickBooks tool that, according to Trap 4 in the QuickBooks report traps file of Anthropic's Small Business plugin, accepts `startDate` and `endDate` and then discards them. It always returns year-to-date figures, and its payload carries `"period": "This Year"`. The file compares a request for 2026-04-01 to 2026-06-30 with one for 2026-01-01 to 2026-01-31. Each returned USD 36,587.65 and 22 units, identical to the cent.